A parking app company picked the strict failure setting for its Claude screening server, so the developer was surprised when a prompt her rules forbid got an answer. Inspection was set to 25% for the rollout.

In Inference hooks for Claude Enterprise, **Block the request** only governs what happens when the AI security server can't deliver a verdict. Requests and files outside **Requests inspected (%)**, found under **Rollout**, proceed without inspection even in that mode. The value runs from 0, which turns inspection off, to 100, which inspects everything. Each request rolls once for its whole conversation turn, so one conversation can have some turns inspected and others skipped. Her prompt may simply have fallen outside the sample, and setting the value to 100 removes that gap.